`$.mcp.call`, `$.agent.spawn`, `$.model.complete`, `$.prompt.submit`, and `$.session.send` are mods API methods to look for in the `calls:` lines that `claude plugin validate` prints for a Claude Code mod (a plugin running code inside Claude Code).

* `$.mcp.call` calls a tool on a connected MCP server, with no permission prompt.
* `$.agent.spawn` starts a subagent by running the `Agent` tool.
* `$.model.complete` uses the user's plan or API key for model calls.
* `$.prompt.submit` submits a prompt and can send it as the user's own words.
* `$.session.send` sends a message that another session's, subagent's, or teammate's Claude reads.